**Moving a Claude Code session from the command line to the desktop app**

Someone who began working with Claude Code in the command-line interface (CLI) and wants to carry on in the desktop app can take the whole session along. The full session context transfers, a capability Anthropic introduced on February 20, 2026. To make the move, the user runs this command from within the CLI session:

```
/desktop
```